Claude Haiku 4.5 launched on October 15, 2025. At that time Anthropic described it as its fastest and most intelligent Haiku model, with near-frontier performance. The launch named three kinds of work for which Claude Haiku 4.5 is ideal: real-time applications, high-volume processing, and cost-sensitive deployments that require strong reasoning.